**`--hook-timeout` before Claude Code v2.1.305**

`--hook-timeout` limits how long the orchestrator lets a `spawn-runner` hook, which starts on-demand runners, keep running in a Claude Code self-hosted environment (public beta on Team and Enterprise plans). Before v2.1.305, a hook that had already exited still reached this timeout while a process it had started held the hook's stdout or stderr open. A failed session's spawn error in the **Activity** tab showed `spawn-runner hook timed out after 60000ms`, or the last lines on the hook's stderr. The orchestrator log showed `timed out after 60000ms, sending SIGTERM to process tree`.